An interactive horror-fiction game asks the Claude API for the next scene, with a backup model set up in case the first one declines. One scene still comes back refused, and the developer assumes the backup never ran.

The game uses server-side fallback, the beta feature (header `server-side-fallback-2026-07-01`) that retries a refused request on another model according to the `fallbacks` field. Two response fields explain a refusal that survives it: `stop_details` and `usage.iterations`, the latter listing each model that ran, in order.

The most likely cause is that the backup did run and declined as well. A `fallback_message` entry in the response is the sign of this. When the developer finds that entry, the fix is to rephrase the request.